**Q: What are "workflows" in Claude Managed Agents multiagent settings? Do I write the steps myself?**

The agent writes them. In a `multiagent_20261001` configuration, passed as `multiagent` to the beta Create Agent endpoint (POST `/v1/agents`, `anthropic-beta: managed-agents-2026-04-01`), enabled `workflows` allow the agent to start workflow runs. Every run follows a plan, which is a program authored by the agent.

A plan has two sources of agents. It can use predefined agents, meaning saved agents listed in `workflows.predefined_agents`, and inline agents, which the plan defines itself and which are not saved. Workflows are enabled by default, and `"workflows": {"type": "disabled"}` prevents the agent from starting runs. Should you disable `inline_agents` under `workflows`, the `predefined_agents` list has to name one agent or more.